**Editor's corrections to a draft article on Claude Haiku models and the Claude API**

*Draft line: "All Haiku models discard old thinking."*

Please name versions. Haiku models through Claude Haiku 4.5 have thinking blocks from previous assistant turns stripped from the conversation history by the API. Claude Haiku 5.5 keeps them by default.

*Draft line: "On Claude Haiku 4.5, delete thinking blocks from the history to save money."*

Cut this advice. On a model that strips previous thinking, you can pass the blocks back and the API removes them automatically. The thinking is billed once, as output tokens, when it is generated, and it doesn't return as input on later turns. This preserves token capacity in the context window (the text the model can reference while responding) for conversation content.

*Draft line: "Long prompts never change the rate you pay."*

Add the exception. Long-context requests are billed at standard pricing, apart from Claude Haiku 5.5, on which prompts over 100,000 tokens cost more. An article about Haiku models can't omit that.

*Draft line: "Attach up to 600 images to any request."*

The figure needs its condition. The maximum for a single request is 600 images or PDF pages, and models with a 200k-token context window allow 100.

*Draft line: "Stay under the token limit and your upload will go through."*

Soften this. A request with many images or large documents might hit request size limits before it reaches the token limit, so readers should check both.